**Rate of extra bootstrap calls in Claude for M365**

The extra bootstrap call that Claude for M365 (the Claude Office add-ins on third-party platforms) makes to refresh admin-provisioned skills is limited differently by trigger. At New chat or a first message, it happens at most once every 30 seconds per open pane, counted from the pane's last read of the skills. Opening a list of skills always calls, unless an earlier call is waiting or skills are still loading; a `/` typed during Claude's reply calls when the reply ends. A pane has one such call open at a time, ends it after 10 unanswered seconds, and has no other per-minute limit.